`user_message_uuid` and `user_message_uuids` are optional fields on `SDKResultMessage`, the final result message in the TypeScript Agent SDK, and either the success arm or the error arm can carry them. The singular field is the `uuid` of the message you sent that the turn answered. The plural field lists the `uuid` of every message you sent that Claude Code answered in that turn.

```typescript
user_message_uuid?: string;
user_message_uuids?: string[];
```